`upstream.allowed_ips` is edited in three steps when `mcp-proxy` in the Claude Enterprise MCP tunnel stack must reach a new address range. First, list the narrowest range that covers the server, plus each private range still in use, since the list replaces the defaults. Second, merge the lines without creating a second `upstream` key. On Docker Compose they go at the top level of `config/mcp-proxy.yaml`, and on Helm they are indented under `gateway.config` in `values.yaml`. Third, apply the change.

```yaml
upstream:
  allowed_ips:
    - 10.0.0.0/8
    - 100.64.12.0/22
```